Retiring a Claude Platform workspace doesn't cost an organization its reporting history. The workspace is deactivated, its historical data stays available for reports, and the Admin API continues to list its keys with an archived mark. To carry out this irreversible step in the Claude Console, open the three-dot **More actions** menu for the workspace and select **Archive workspace**.